A QA engineer named Farida has a raw, uncompressed test clip on disk and wants to pull any single picture out of it by number, so her Windows test harness can feed known images into a Zoom session.

`LoadYUVFrame` in the Zoom plugin's Windows Send Raw Video example (anthropics/knowledge-work-plugins) does this for a raw YUV file. It opens the file with `std::ifstream` in `std::ios::binary` mode and returns false if that fails. Because every YUV420 frame has the same size, it jumps to frame `frameIndex` by multiplying, then reads the Y, U and V planes in that order and returns `file.good()`:

```cpp
std::ifstream file(filename, std::ios::binary);
if (!file.is_open()) return false;

size_t ySize = width * height;
size_t uvSize = ySize / 4;
size_t frameSize = ySize + uvSize * 2;

file.seekg(frameIndex * frameSize);

file.read(yBuffer, ySize);
file.read(uBuffer, uvSize);
file.read(vBuffer, uvSize);

return file.good();
```

Farida passes in the clip's width and height along with the three buffers.